**`E2E_REPLY_URL`**

`E2E_REPLY_URL` is set on a remote test runner for a Claude Code self-hosted environment (public beta, Team and Enterprise plans) and points to an endpoint that the test driver controls. The capture Stop hook POSTs each turn's final reply to that URL plus the session ID, after changing the `cse_` prefix of `CLAUDE_CODE_REMOTE_SESSION_ID` to `session_`. If the URL or the session ID is empty, the hook does nothing, and it always exits 0.

```sh
#!/bin/sh
[ -n "${E2E_REPLY_URL:-}" ] || exit 0
sid=$(printf '%s' "${CLAUDE_CODE_REMOTE_SESSION_ID:-}" | sed 's/^cse_/session_/')
[ -n "$sid" ] || exit 0
jq -r '.last_assistant_message // empty' | \
  curl -fsS -X POST --data-binary @- "$E2E_REPLY_URL/$sid" >/dev/null 2>&1
exit 0
```